A freelancer must write up why a genealogy-research assistant on Claude Mythos 5.2 loses its reasoning mid-conversation. He has no measurements yet and wonders whether the report has to wait for them.

It can start now. Claude Mythos 5.2 has preserved thinking, where the Claude API rejects or drops a replayed `thinking` block once the system prompt, tools or messages before it have changed. The report for a preserved-thinking migration states three things at the top: scope, quality bar and baseline. Until the workflow's later step supplies it, the baseline may read "pending Step 2".

```text
Scope: request builder, compaction and resume paths
Quality bar: agreed with the product owner
Baseline: pending Step 2
```

When numbers arrive, they count conversations that keep their reasoning. Counting requests overstates the damage, because one stale block fails again on every later replay.